**So is a Claude Fable 5.2 agent ever allowed to give up once it has the "Finishing work" instructions? And must I paste them verbatim?**

Stopping is allowed, but the text calls it "very rarely merited." "Finishing work" is Anthropic's suggested system prompt text for Claude Fable 5.2 agents that end turns too early, and it names two cases where stopping before completion makes sense: the task can't move forward without user input, or the blocker is deliberate and should not be worked past. Confirmation for risky or destructive actions still applies. You don't need to copy it word for word. Treat it as a starting point and adapt it to your use case, making the system prompt change in new conversations only.